**Seeing model requests and tool executions as spans**

Suppose an administrator wants spans in the company's OpenTelemetry collector that cover the model requests and the tool executions in Claude Desktop on third-party (3P). The app's export to your own collector can supply both kinds of span. The part of the export responsible for them is named Traces, and it is in beta.